**Troubleshooting `docker compose run --rm setup` for MCP Tunnels**

These checks apply to Docker Compose deployments of MCP tunnels on Claude Platform (research preview) that use programmatic access. The setup component is the container that authenticates through Workload Identity Federation and stores the tunnel ID and certificate authority (CA) in `data/`.

**Authentication fails.** Verify three variables: `ANTHROPIC_FEDERATION_RULE_ID` (an `fdrl_...` value), `ANTHROPIC_ORGANIZATION_ID`, and `ANTHROPIC_IDENTITY_TOKEN`, which holds an OIDC JWT from the host's identity provider. Compare the audience you requested when minting that JWT with the audience on the federation rule; the two must match.

**The federation rule belongs to a non-default workspace.** Export `ANTHROPIC_WORKSPACE_ID=wrkspc_...`. Without it, setup uses the organization's default workspace. The workspace in effect is also where an auto-created tunnel ends up.

**Setup cannot write its output.** The containers run as UID `65532`, not root. Give that user the directory with `sudo chown 65532:65532 data` from inside `mcp-tunnel/`.

**You are unsure whether a retry is safe.** `setup init` is idempotent over `data/`. Running it again reuses the tunnel ID and CA stored there and never produces a second tunnel.

**A new CA needs registering but both certificate slots are full.** Setup generates and registers a fresh CA in only two situations: `data/` is empty, or `TUNNEL_ID` has changed. The limit of two active certificates then applies, so revoke one in the Claude Console before running setup.

**Connections out of the host fail.** The host needs outbound 443 TCP to `api.anthropic.com` and 7844 TCP and UDP to the tunnel edge.